Layla organizes trade exhibitions, and her next quarter includes events in Dubai, Riyadh, Doha and Istanbul. She drafts exhibitor briefs with an AI assistant and has been asking local partners, one by one, whether it is offered in their country.

Claude is accessible in all four host countries: the United Arab Emirates, Saudi Arabia, Qatar and Türkiye. The Middle Eastern locations where Claude can be accessed are Bahrain, Iraq, Israel, Jordan, Kuwait, Lebanon, Oman, Palestine, Qatar, Saudi Arabia, Türkiye (Turkey) and the United Arab Emirates. Rather than polling partners, she can compare each new venue with the list in the Claude Help Center article "Where can I access Claude?". The entry for the Istanbul show is spelled "Türkiye (Turkey)", so both names lead to it.